While reviewing a pull request, a senior engineer at a telehealth startup notices that the code opens the Zoom Contact Center chat screen first and attaches its event handlers afterward. She checks whether that order is the recommended one.

The lifecycle in the `build-zoom-contact-center-app` skill, part of the partner-built Zoom plugin in the anthropics/knowledge-work-plugins repository, puts the two steps the other way around. Step 4 is "Register listeners/delegates before user interaction." Step 5 then starts the flow, and the skill names three ways of doing that: `fetchUI`, `startVideo`, or the web SDK open/show path.

Her review comment asks the author to move the listener registration above the call that starts the flow, so that the handlers are in place before the user interacts with the chat.